A multi-turn capture is a recorded conversation that continuous integration (CI) can replay against the Claude API to guard preserved thinking, the feature that binds each thinking block to the system prompt, tools and messages before it. Keep one capture per traffic class and replay each with `prefix_mismatch_behavior` set to `"error"` on a preserved-thinking model such as Claude Fable 5.2. A newly introduced prefix edit, meaning a change to something already sent, then makes the replay fail, and the build fails with it.